`agent_proxy_dangerous_cloud_calls_blocked` is the log line to look for after rolling back Claude Code's self-hosted Agent Proxy. Check the restarted proxy's log for a new one; without it, the blocks on dangerous cloud calls are off. If the restore removes or changes the variable for these blocks, set it again before restarting. An older proxy can ignore that variable, so rely on the permissions of the proxy's cloud identity and of saved cloud credentials as the limit.